# Decision guide: three Claude API properties that concern tool inputs

When the arguments Claude sends to a tool are the concern, three properties on a Claude API tool definition are relevant. Each answers a different need.

**Names and inputs must follow your definitions.** Set `strict: true`, the switch for strict tool use. All tools support it except four: `mcp_toolset`, `computer_toolset_20260801`, `browser_toolset_20260801` and the wait tool (`wait_20261101`). On a user-defined tool, it also prevents you from listing a code execution caller in `allowed_callers`.

**Claude should see what a good call looks like.** Supply `input_examples`, a set of example input objects. It works on user-defined tools and on client tools whose schema Anthropic defines, such as the memory or text editor tool. Server tools cannot use it, and neither can the computer use toolset, the browser use toolset or the wait tool.

**You want control over how the input streams.** Set `eager_input_streaming` to `true` for fine-grained input streaming, or to `false` to keep standard buffered streaming. The choice applies to one tool at a time, and only user-defined tools offer it.

| Tool | `strict` | `input_examples` | `eager_input_streaming` |
| --- | --- | --- | --- |
| User-defined tool | Yes | Yes | Yes |
| `text_editor_20250728` | Yes | Yes | No |
| `web_search_20260318` | Yes | No | No |
| `browser_toolset_20260801` | No | No | No |
| `wait_20261101` | No | No | No |

For instance, a user-defined tool that saves long documents can use `eager_input_streaming: true`, whereas the Anthropic-defined text editor tool has no such property.